A quality assurance manager wants a fixed list for judging whether the intake stage of a review was really finished.

The Prior Authorization Review skill in the anthropics/healthcare GitHub repository supplies nine quality checks to satisfy before completing Subskill 1 (Intake & Assessment):

- Request ID generated
- Provider credentials verified
- ICD-10 codes validated with details
- CPT/HCPCS codes validated via CMS Fee Schedule
- Coverage policy identified (or documented as not found)
- All policy criteria evaluated
- Recommendation generated
- Assessment file created with valid JSON
- Audit justification document created with all citations and evidence

A case with no matching policy can still satisfy the fifth check, provided the absence is documented. For the last two checks, the manager can open `waypoints/assessment.json` to confirm that the JSON is valid and `outputs/audit_justification.md` to confirm that the citations and evidence are there.